**Why does my parser choke on `get_a_whiteboard` from Zoom Whiteboard MCP? I coded it to expect one object.**

The tool name suggests a single object, but that assumption may be the cause. The Zoom plugin, a partner-built Claude plugin in the anthropics/knowledge-work-plugins repository, reports in its Whiteboard MCP reference that `get_a_whiteboard` returned a list-style payload containing the matched whiteboard, rather than an obviously single-object payload. Because of that observation, the plugin's reference advises parsing the response shape you actually receive from the live server instead of assuming that the name implies a unique-object response. Inspect a real response from your own call and write the parser against that.